"Verifier Patterns — Olympiad Subset" is a reference file, `verifier_patterns.md`, inside the math-olympiad plugin in Anthropic's claude-plugins-official GitHub repository. The plugin is a competition math solver with adversarial verification, and this file is written for a verifier that has no tools and works by reasoning alone. Every pattern it lists is a mental check to run on a candidate proof. According to the file, the patterns are the specific ways proofs go wrong that self-verification misses.